`ant beta:sessions:events stream`, part of the preview `ant` CLI, live-tails the responses of a Managed Agents session, delivered as an SSE stream of events. The "Agents that remember" workshop from Code with Claude 2026 runs it in a second terminal while messages are sent from the first. Here `$SES_A` holds the session ID:

```bash
ant beta:sessions:events stream --session-id "$SES_A" --max-items -1 --format pretty
```